An agent builds pull requests from unknown contributors while another agent works on the team's vetted repositories. The first runs untrusted code, so the two should not share a setup. On self-hosted Claude Managed Agents sandboxes, where tools execute on your infrastructure and Anthropic cannot sandbox that execution, the separation is yours to arrange. Splitting the environment alone is not the full rule. Put each side in a separate workspace as well, giving one workspace plus one environment per trust boundary.